**Our on-call person sometimes takes an hour to approve a call. I figure the agent is frozen for that hour, which is fine by us. Correct?**

Not with async tools. In Claude Managed Agents (beta), async tools let the agent keep working while tool calls are open, and that includes calls awaiting approval. The one call whose `evaluated_permission` is `ask` waits for your `user.tool_confirmation`, but the agent's other work continues during that hour.

This is a risk if you rely on an approval to hold back an action, because the approval holds one call and doesn't pause the agent. Review that design before you enable the feature. Also make sure that your client handles every custom tool the agent has and every call that can need confirmation.